Extra cost around declined Claude requests has three avoidable causes, each with its own remedy. Later turns sent to the model that declined are likely to be declined again, so route them to the model that answered, at the cost of not using the first one. A retry writes the conversation to the second model's prompt cache, so redeem fallback credit, which bills the already cached part at the read price. Prompts requesting the model's reasoning can draw a `reasoning_extraction` refusal, billed every time, so change those prompts. Together these are Claude Platform's three ways of controlling spend on refusals and fallback.